`find_one_by` is an optional argument of the `anthropic_beta_claude_tag_slack_channel` data source in the Anthropic Terraform provider (public beta). Inside it, `slack_workspace_id` is required and names the Slack workspace whose channels are listed. The value is Slack's identifier for the workspace, as in the channel object's `slack.workspace_id`. It is not the workspace object's `id`.

```hcl
data "anthropic_beta_claude_tag_slack_channel" "example" {
  find_one_by = {
    slack_workspace_id = "T0123ABCD"
    slack_channel_id   = "C0456EFGH"
  }
}
```